**Q: To get going quickly, can I give the Claude Code self-hosted Agent Proxy's cloud identity Editor or an admin policy and tighten it later?**

No. Set the limits before you add the identity's entry to the proxy's secrets file. By default, sessions can make any call the identity is permitted on the hosts that entry lists, writes and secret reads included.

For the self-hosted Agent Proxy's AWS or Google Cloud identity:

* Don't grant Owner, Editor, or administrator-level roles or policies.
* Don't grant rights to manage IAM.
* Grant read access to the secrets the proxy reads, and to no others.
* Keep secret stores and other risky hosts out of the secrets file entry.